**Q: Why did MVB Bank go with Claude, and did it compare other models first?**

MVB Bank tested several AI models. According to Anthropic's case study on the bank, MVB chose Claude because Anthropic's approach to safety matches the oversight a regulated bank works under. Language handling also stood out in the testing. Joel Hawks, MVB's SVP of AI, Automation, and Data, said: "Claude handles natural language remarkably well, far better than the other models we tested." He noted that banks work with complex documents every day, from loan files to regulations and policies, and that Claude "breaks them down into relevant summaries our teams can act on." That comparison is Hawks's assessment from MVB's own tests.